**One task on a website, another in a desktop program**

A veterinary clinic group wants an agent to do two chores: reorder supplies through a vendor's web shop, and enter the delivery into an old practice-management program installed on a desktop. The developer wonders whether a single kind of Claude tool is meant for both.

Claude Platform has a separate tool for each setting. The browser use tool lets Claude navigate, read, and interact with webpages, and it works in your own browser environment. That matches the vendor's shop, where everything happens on web pages. The computer use tool gives Claude control of a desktop environment through screenshots, the mouse, and the keyboard. That matches the installed program, which is operated by looking at the screen, clicking and typing. The dividing question is whether the target is a webpage or a whole desktop.